`user.custom_tool_result` is the event that returns a custom tool's result to a Claude Managed Agents session (beta). It has a `custom_tool_use_id`, a `content` list with the result text, and an `is_error` flag. The ID, `call_id` below, is the `id` of the `agent.custom_tool_use` event that announced the call. A Python client sends it through `client.beta.sessions.events.send`:

```python
client.beta.sessions.events.send(
    session_id,
    events=[
        {
            "type": "user.custom_tool_result",
            "custom_tool_use_id": call_id,
            "content": [{"type": "text", "text": text}],
            "is_error": is_error,
        },
    ],
)
```